**Code Review: A Python Handler for Claude Tool Calls**

This handler runs after Claude, called through the API, returns a tool use block asking for `get_current_datetime`. Claude only requests the call, so this code is responsible for executing the function and sending back the output. The submitted version was:

```python
block = response.content[1]
result = get_current_datetime(block.input)
messages.append({
    "role": "assistant",
    "content": [{
        "type": "tool_result",
        "tool_use_id": "get_current_datetime",
        "content": result,
        "is_error": False
    }]
})
```

**Arguments.** `block.input` is a dictionary of parameters, and it is being passed as one positional value. Write `**block.input` so that it unpacks into the keyword arguments the function expects.

**Role.** A tool result belongs in a message with role `"user"`, not `"assistant"`.

**ID.** `tool_use_id` must match the ID of the tool use block that requested the call. The function's name is not that ID, so use `block.id`.

**Errors.** `is_error` is hard-coded. It should be true when an error occurs during execution and false when the tool runs cleanly.

The revised version follows. Its author chose to send the exception text as `content` when the function fails:

```python
block = response.content[1]
try:
    result = str(get_current_datetime(**block.input))
    failed = False
except Exception as e:
    result = str(e)
    failed = True

messages.append({
    "role": "user",
    "content": [{
        "type": "tool_result",
        "tool_use_id": block.id,
        "content": result,
        "is_error": failed
    }]
})
```